**Is there a waiting period before a completed batch can be deleted?**

*We copy Claude batch results into our warehouse minutes after processing ends. Do we need to hold off before removing the batch?*

You can remove it right then. After a batch in the Message Batches API has finished processing, the timing of deletion is up to you, whether that is a minute later or weeks later. Send the request with the batch's ID in place of the path placeholder:

```
DELETE /v1/messages/batches/{batch_id}
```

One condition matters: the batch must be done. A batch still in progress has to be canceled before it can be deleted. If you never send the call, the request and response data is stored for up to 29 days after batch creation.